The Scientific Problem Selection skill for Claude supports two modes of use. A scientist can treat it as an end-to-end collaborator across the whole process, which runs from initial ideation through project execution. Alternatively, the skill can be applied to any single step of that process, such as assessing risk or selecting success metrics, without going through the others.